**`components`: six types, sorted by type and then name**

`components` on a Claude Enterprise Plugins API plugin lists the contents of the served version, the one members receive, or is `null` when not recorded. Each entry has the keys `type`, `name`, and `description`. Entries are ordered `skill`, `mcp_server`, `command`, `agent`, `hook`, `cli`, and by name inside each type. An MCP server's `name` is its key in the manifest, a hook's is the event it runs on, and a CLI's is the executable's name. Those three types always have a `null` `description`.